A platform engineer at a video-subtitling company is deciding which cloud permissions a new reporting job needs in order to read Claude token counts and dollar costs. One division uses Claude Platform on AWS, and another uses Claude Models on Google Cloud (Anthropic managed).

Both can call the beta Usage and Cost Analytics API (`/v1/organizations/analytics/usage` and `/cost`), and Admin API keys work on neither platform.

On Claude Platform on AWS, the IAM actions `ListAccountUsage` and `ListAccountCost` authorize the calls. Each request covers only the workspaces in its endpoint's region, so a division with workspaces in two regions needs requests to both regional endpoints.

On Claude Models on Google Cloud (Anthropic managed), the job calls the organization-level base URL with Google Cloud credentials. `/usage` needs the `usageAnalytics.list` permission and `/cost` needs `costAnalytics.list`. `roles/claude.admin` is the only predefined role that grants them.